**Can admins be managed programmatically, or is the Admin API no help there?**

It can help now. Anthropic announced on January 7, 2027 that the Admin API is able to manage admins in most Claude Console organizations. If you remember this as something the Admin API couldn't do, your information predates that change.

Pay attention to the word "most": the capability is not stated for every Claude Console organization, so confirm that yours is covered before you build automation around it. A separate change from the same date is also relevant to such automation. By default, API keys can no longer perform sensitive actions, such as inviting members, in a Claude Console organization.